**How to store conversation history when you use client-side refusal fallback**

The beta refusal fallback middleware in the Claude SDKs retries refused requests on other models, and it marks a handover in the response with a `fallback` block. These steps cover sending such responses back as history.

1. **Save responses as they come.** Before sending a request, the middleware strips `fallback` blocks from the history, so you don't need to delete them.

2. **Check every client that reads the history.** A client without the middleware passes `fallback` blocks along untouched, and the Claude API then needs a `server-side-fallback` beta. The Rust SDK and the `ant` CLI have no middleware.

3. **Find out what else your SDK cleans.** In a turn that contains a `fallback` block, the C#, Go, and Java middleware removes these blocks when they come before the last `fallback` block:
   - thinking blocks
   - `connector_text`
   - every `tool_use`
   - each `server_tool_use` that has no result

4. **Do that cleanup yourself in Python, TypeScript, and Ruby.** Those SDKs take out the `fallback` blocks and nothing more. After a fallback that happened partway through a stream, omit the blocks listed in step 3 on your own.

5. **Finish the job in PHP.** On streaming requests, `RefusalFallbackMiddleware` drops unanswered `tool_use` blocks from such a turn. The remaining kinds are yours to leave out.

6. **Expect thinking blocks in other turns to be sent.** The middleware forwards them unchanged, and the API discards whichever ones the fallback model can't read.